A tarot-themed entertainment app keeps its readings varied with this line, added when the `anthropic` Python SDK 1.x dropped the sampling arguments from its method signatures:

```python
client.messages.create(..., model="claude-sonnet-4-6", extra_body={"temperature": 0.9})
```

The developer wonders whether the trick is permanent. It depends on the Claude API version. SDK 1.x sends `2023-06-01`, where `temperature`, `top_p` and `top_k` still exist and each model decides whether to honour them; Claude Sonnet 4.6 accepts them, whereas Claude Opus 4.7 and later answer with a 400.

Version `2026-10-21`, the one SDK 2.x sends, rejects all three on every model. Since `extra_body` only merges its contents into the request JSON, it cannot get a rejected parameter accepted. Remove the line's `extra_body` setting before the app starts sending `2026-10-21`.